Priya has written Python scripts for years, and her manager now wants her to add an AI assistant to the company's internal tools. She has been piecing together blog posts and wants a single ordered path from her first request to working agents.

Claude Academy, at academy.claude.com, offers a course for this called "Building with the Claude API". She finds it in the Academy's Courses area. Its modules are listed in this order:

1. Accessing Claude with the API
2. Prompt evaluation
3. Prompt engineering techniques
4. Tool use with Claude
5. RAG and Agentic Search
6. Features of Claude
7. Model Context Protocol
8. Anthropic apps - Claude Code and computer use
9. Agents and workflows
10. Final assessment

The sequence begins with getting an API key and making a request, and it reaches agents just before the closing assessment.